**Q: My middleware throws a PSR-18 client exception, yet the catch block in my controller never matches it. I get `APIConnectionException` instead. Why does the type change?**

The Anthropic PHP SDK gives that exception type special handling. When a middleware throws something that implements the PSR-18 `ClientExceptionInterface`, the SDK treats it as a connection error, and your calling code sees `Anthropic\Core\Exceptions\APIConnectionException` rather than the exception you threw. Update the catch block to expect `APIConnectionException`.

This is one of only two exceptions to the usual rule that whatever a middleware throws reaches your code unchanged. The other is `Anthropic\Core\Exceptions\RetryableException`, which makes the SDK retry the attempt and is rethrown as is once retries run out.